**We're handing a Claude Tag channel back to admins who work in claude.ai. How do I take it out of Terraform without deleting it?**

Have Terraform forget the resource. For a Claude Tag channel (`anthropic_beta_claude_tag_slack_channel`) or a Bundle target (`anthropic_beta_claude_tag_bundle_target`, which attaches a Bundle to a channel or workspace), you have two options. One is a `removed` block. The other is to run `terraform state rm` on the resource and delete its block afterward.

Order matters in the second option. Deleting the block while the resource is still in state is a destroy, which removes a channel from Claude Tag or detaches a Bundle. These resources use the beta Claude Tag API, available to Claude Enterprise organizations only.